When debugging a Claude Managed Agents session from a terminal, token usage, status events and tool inputs and results may be wanted from the first moment. Once attached, a developer can flip that detail on and off with Ctrl+O, move through the transcript with PgUp and PgDn, and press End to restart the live following that an upward scroll paused. To begin with everything expanded, the `ant` CLI accepts `--verbose` (short form `-v`) on `ant beta:sessions connect`:

```sh
ant beta:sessions connect sesn_011CZkZAtmR3yMPDzynEDxu7 -v
```